Egress substitution is the mechanism behind `environment_variable` vault credentials in Claude Managed Agents (beta): the real secret is inserted as a request leaves, never within the sandbox. Code running locally handles only an opaque placeholder. A client is suitable if it sends that value verbatim in an outbound request, in a header or body location that `injection_location` enables. A client that checks the credential's format on startup might refuse the placeholder. One that derives a request signature from the secret, as AWS SigV4 does, will compute an invalid signature.